Any browser can open the live pages that Claude Code generates from a session. The feature that creates them, as of Anthropic's announcement on June 18, 2026, was offered from the Claude Code CLI and from the desktop app. Its status was beta, and the account types named for it were Team and Enterprise. The pages in question are called Claude Code artifacts.